Deji runs platform engineering at an online marketplace. His developers complain that small changes sit for days waiting for sign-off from other departments, and he is looking for a way to shrink those waits.

In the claude.com webinar "How to Roadmap with Decisions Rather Than Dates," Will Larson, CTO at Imprint, covers minimizing cross-functional approval gates, meaning the points where one team must wait on another's sign-off, by using clear automatable interfaces. The example the webinar gives is Linear issues being resolved automatically by an internal harness. This is one of the methods the session presents for moving toward a roadmap constrained by decisions rather than dates. The webinar is available on demand as part of the Guest Lecture: Leadership in Engineering series, whose views belong to the speakers and not to Anthropic.